**I figured each retry of a Managed Agents webhook gets a fresh ID, so I was planning to hash the body to catch duplicates. Is that the right approach?**

There's no need to hash anything, because the assumption is backwards. The top-level `id` of a Claude Managed Agents webhook, also sent as the `webhook-id` header, is assigned per event, not per delivery. Every retry carries it unchanged, which makes it the key to deduplicate on.

In a Python SDK Flask handler, after `client.beta.webhooks.unwrap()` returns `event`:

```python
if event.id in seen_event_ids:
    return "", 204
seen_event_ids.add(event.id)
```

`seen_event_ids` is your own record of handled events. A repeat gets a 2xx acknowledgment and no further processing, while a new `whe_` ID continues to the code that switches on `data.type`.